**Accuracy and affiliation in the nextflow-development skill's disclaimer**

The disclaimer of the nextflow-development skill, which runs nf-core pipelines as part of the bio-research plugin in Anthropic's knowledge-work-plugins repository, makes three statements about accuracy and affiliation. Anthropic does not guarantee the accuracy of bioinformatics outputs. Users should follow standard practices for validating computational analyses. The integration "is not officially endorsed by or affiliated with the nf-core community."